**snapchat-ads-commerce-catalog**

The snapchat-ads-commerce-catalog skill is the commerce review skill in Snapchat Ads – Automations.app, a plugin of 12 Snapchat Ads skills listed in the Claude marketplace on claude.com. It reviews three things for Snapchat Ads: commerce feed health, concepts for Collection Ads, and results at the product level.